A university developer is planning a course-scheduling integration with Zoom. The limit tables he is reading have columns for Free, Pro and Business+, and his school has an Education account, so he can't tell which column applies. According to the REST API rate-limits reference in the Zoom plugin from Anthropic's knowledge-work-plugins repository, the Business+ rate-limit tier includes four account types:

- Business
- Education
- Enterprise
- Partners

His Education account therefore uses the Business+ column. For the main REST API, that column lists 80/sec for Light endpoints, 60/sec for Medium, 40/sec for Heavy and 20/min for Resource-Intensive, with Heavy and Resource-Intensive sharing a daily limit of 60,000. An Enterprise or Partner account reads from the same column.